**What should go in a prompt when I ask Claude for a sales proposal deck?**

Cover four things: who the client is, which documents Claude should draw on, which slides you want, and roughly how long the deck should be. A compact version looks like this:

```
I'm putting together a proposal deck for Midwest Regional Health. Use the discovery call notes, their RFP, our competitive analysis and our standard pricing sheet. Include executive summary, their challenges, our solution, implementation approach, pricing, case study, timeline and next steps. Keep the deck to about seven slides.
```

If those documents are in Google Drive, enable the Google Drive integration so that Claude can find them. The slide count can be approximate.